**SSH clients for Claude Desktop on Windows**

Claude Desktop's built-in SSH client and an OpenSSH client are the two programs that can connect a Windows device to the host of an SSH remote session. The built-in client is part of Claude Desktop, while an OpenSSH client is a separate program on the device, such as Microsoft OpenSSH. Claude Desktop's settings for the SSH client are not limited to other operating systems. They apply to Windows devices too.